Opting into tasks through a field on the tool call no longer works in the Tasks extension of the Model Context Protocol (MCP) under protocol version `2026-06-30`. The client instead includes `io.modelcontextprotocol/tasks` in its per-request capabilities, and the server decides whether to create a task. If the old field still arrives, SEP-2663, created on 2026-04-27, requires that the server MUST disregard it as an unknown field. That field is the `task` parameter of `CallToolRequest`, from the `2025-11-25` experimental feature.